Before any new data tool reaches her firm's analysts, Priya, who runs IT procurement, reads what the vendor says about logins and access rights. An analyst team has asked for credit research inside Claude, and she wants to know how the vendor describes control over who gets in and what they can see.

The Claude marketplace listing for the Fitch Solutions plugin answers this briefly. It states that the plugin is "Built for regulated environments with enterprise-grade authentication and entitlement controls." Authentication confirms who a user is, and entitlement controls govern which content that user may access. The listing also calls the plugin's single MCP connection, which carries Fitch Ratings, CreditSights and BMI content, "governed." These statements are the listing's own claims about the plugin, and Priya records them that way in her review notes.